Per-message effort, the beta feature that switches Claude Fable 5.2's effort level inside a conversation and preserves the prompt cache, may be unavailable where an application runs. Levels can still be changed in that case, with the risk that cached messages are invalidated. To move from `medium` to `high`, for instance, send the following request with a different top-level `effort` value.